The identifier `browser_toolset_20260801` belongs to the browser use tool on Claude Platform. Its job is work carried out inside webpages. Model support differs within the Haiku line: Claude Haiku 5.5 can use it, while Claude Haiku 4.5 cannot. A team migrating Messages API code from Claude Haiku 4.5 therefore gains this tool with the move. It has a different name from `computer_toolset_20260801`, the toolset that gives Claude Haiku 5.5 computer use.